When a plant's export fails to arrive, the stored figures for that production day are left null and are never written as zero. The entry also carries `data_complete: false` and names what was missing. These rules govern the day record, one per production day under the key `<site>_<YYYY-MM-DD>`, whose fields are set by the contract `shared/contracts/pulse-day-record.md`. The skill that builds it is `morning-plant-pulse`, the overnight reporting chain in Anthropic's Claude for Manufacturing plugin.